Writing new Pact tests and auditing existing ones are split between two agents in Swagger Contract Testing, a Claude marketplace plugin. Reviews of Pact consumer tests and provider verification code, such as an audit for best practice violations, go to pact-reviewer. New consumer tests and provider state handlers, built from example request/response pairs, OpenAPI specs or existing code, come from pact-generator.